Every time her simulation tool needs a missing parameter, Hana's server throws away twenty minutes of computation, fails the call, and waits for the researcher to start again with the value filled in. The lab is tired of paying for the same work twice.

The persistent workflow in Model Context Protocol (MCP) proposal SEP-2322 (created 2026-02-03) fits her case. It runs on MCP Tasks, which are likely to be longer running, to have state associated with them, and to cost more to compute. For those reasons a request for more information does not end the original operation, such as the tool call. Hana's server marks the task `input_required`, can pause, and resumes processing once the client supplies the input through `tasks/input_response`.

Because SEP-2322 is a Final proposal preserved as a historical record, the current MCP specification is authoritative where the protocol changed later.